**Reading the console: three imagined runs of a Go tool loop**

The Anthropic Go SDK's example of a manual tool loop builds its client, tools and first message once, then calls `client.Messages.New` on every pass with `Model: "claude-opus-5-6"`, `MaxTokens: 16000`, `Messages` and `Tools`. It imports only `github.com/anthropics/anthropic-sdk-go/v2` and the standard library. After each response is appended to the history, this code decides what appears on screen (`pauses := 0` is declared before the loop):

```go
for _, block := range resp.Content {
    if text, ok := block.AsAny().(anthropic.TextBlock); ok {
        fmt.Println(text.Text)
    }
}
if resp.StopReason == anthropic.StopReasonPauseTurn {
    pauses++
    if pauses > 5 {
        log.Fatal("turn still paused after 5 resumes")
    }
    continue
}
pauses = 0
if resp.StopReason != anthropic.StopReasonToolUse {
    break
}
// second walk over resp.Content: run each anthropic.ToolUseBlock
```

The stop-reason sequences below are hypothetical, and the second and third assume that a server-side tool has been added to `Tools`.

*Run A: `tool_use`, then a final answer.* Any text in both responses is printed. The second walk over the content runs only for the first response.

*Run B: three pauses, `tool_use`, four pauses, a final answer.* A `pause_turn` signals that a server-side tool hit its iteration limit. For each one the loop prints whatever text arrived and re-sends, with no client tool executed and no result message added. Seven pauses occur in total, yet nothing aborts: the `tool_use` response reset the counter, so it never passed 4.

*Run C: six pauses in a row.* The first five are resumed. The sixth raises `pauses` to 6, and the console ends with "turn still paused after 5 resumes". Text in that sixth response still appears above the message, because printing precedes the check.